A bicycle-repair assistant lets riders send two messages back to back, and the app stores them as consecutive `user` turns. After an earlier turn was altered, the Claude API returned the preserved-thinking 400, meaning the conversation before a replayed `thinking` block had changed. The app cannot send `prefix_mismatch_behavior: "drop_block"`, so the developer must clean the transcript herself.

The usual manual repair is to delete the block named in the error plus every later `thinking` and `redacted_thinking` block. They stay out from then on, because putting a removed block back invalidates blocks produced while it was gone.

Her transcript falls under the exception. When the history contains two messages of the same role in a row, or any `role: "system"` messages, strip every `thinking` and `redacted_thinking` block rather than only those from the named block onward.